# Decision Guide: Four Calls from the On-Call Kit's Web-Shop Example

The fictional `#checkout-oncall` run in Anthropic's oncall-kit repository records how an invented web-shop team handled four on-call decisions.

**Card declines spike near a deploy. Is the deploy at fault?**
Check the upstream payment processor's status feed before correlating with deploys. In the example, a replayed incident blamed a decline spike on a deploy that was coincidental, and this rule was added to the `card-declines.md` reference as a result.

**An incident has gone quiet. Should it be flagged stale?**
Ask whether the available checks would surface that incident's specific symptom. If they would not, hold off and say why, because a healthy proxy proves only the path it measures. INC-368 was flagged stale with checkouts flowing and the thread quiet for a full day. Hours later it re-fired, as the processor's webhook delivery degraded while checkouts stayed healthy. The lesson now sits in `lessons.md` and in the staleness rules of `ONCALL.md`.

**The diagnosis proposes ramping down a feature flag. Who acts?**
Claude writes the plan and a human runs it. For INC-372 the plan took the new-checkout-flow flag through 25% → 10% → 0% with 10-minute holds, aborting and restoring if the decline rate moved. The on-call engineer executed it by hand in four minutes.

**People keep asking "what's the state of things". Is on-demand status enough?**
The kit's weather routine is an opt-in status routine. The fictional team adopted it on 2026-07-06, when two overlapping incidents made such questions spike. Its `ONCALL.md` records the cadence targets. A week of the cycle log in `weather-week.md` shows six posts, dozens of silent cycles and a reason for every skip.